**Do we have to migrate off Opus 4 before we can offer Enterprise Frontier Safeguards to our customers?**

Not if you run one of the supported versions. Six version 4 Claude models support offering Enterprise Frontier Safeguards (EFS) to customers, and four of them are Opus:

- `claude-opus-4-5-20251101`
- `claude-opus-4-6`
- `claude-opus-4-7`
- `claude-opus-4-8`
- `claude-sonnet-4-6`
- `claude-haiku-4-5-20251001`

Match the IDs exactly: Opus 4.5 and Haiku 4.5 carry date suffixes, while the other four don't. `claude-sonnet-4-6` is the only version 4 Sonnet on the list. EFS keeps eligible customers' safety data in a bucket that you or they hold. Offering it is in beta and requires Anthropic's approval.